The `quickdesign` skill, which guides Claude in generating media through the `quickdesign` CLI, classes a video as a multi-segment promo or explainer under either of two conditions. The first is that total speech runs longer than 15 seconds, since 15 seconds is the cap on a single Seedance 2.0 segment. The second is that the user wants angle cuts or framing progression. Either condition alone is enough to place the job in the multi-segment category.